**Q: Why does `claude-fable-5-2` reject my request when I name the exact tool it must call? The tool definition itself is valid.**

The problem is `tool_choice`, not the definition. Claude Fable 5.2 doesn't support forced tool use, so `{"type": "tool", "name": "..."}` returns a 400 `invalid_request_error` from the Messages API. Loosening it to `{"type": "any"}` produces the same error. Use this instead:

```json
"tool_choice": {"type": "auto"}
```

If you were forcing the call to get JSON that matches a schema, you have two replacements: set `strict: true` to use strict tool use alongside `auto`, or use JSON outputs. One exception applies. In an organization with customer-managed encryption keys, neither option is available for Claude Fable 5.2, so omit `strict` and validate the tool input yourself.